Code Review and Claude Approvals belong to a group called the Claude Ship agents. The member of that group that pushes fixes to GitHub pull requests for failing checks, merge conflicts, and review feedback is PR Steward. It works on findings that Code Review marks **Important** and on what the Claude Approvals check waits for when a commit can fix it. Team and Enterprise plans offer PR Steward as a public beta.